**The `/hooks` menu in Claude Code**

`/hooks`, typed in a Claude Code terminal session, opens a read-only browser of your configured hooks, the handlers that run automatically at points in the session lifecycle. Select a hook and the menu shows the full text of what it runs, along with where it's defined, for example the path of its settings file or the name of its plugin. At the end of the list is an `All events` entry. Choosing it displays every hook event, even those that have no hooks configured.